Felix helps maintain an official Model Context Protocol (MCP) SDK and receives a private advisory describing a real bug. The researcher found it by reading the code, and nothing suggests that anyone has used it in an attack. Felix is unsure whether this starts the urgent chain that ends at the Linux Foundation.

It does not. In the MCP project, a vulnerability with no evidence of exploitation is not an escalation event under the EU Cyber Resilience Act (CRA). That escalation, which begins with immediately notifying a Core Maintainer or Lead Maintainer in `#security-disclosures` on Discord, is for actively exploited vulnerabilities and severe incidents such as a compromised release process. Felix handles this report in the ordinary way, coordinating the fix and advisory across every affected SDK. If he later learns that the bug is being actively exploited, he must give that notice immediately.